"Unwanted write" and "lost thread" are two breaks in the break map of Anthropic's single-agent-loop-kit skill, both expected after a fold or a merge of subagents. An unwanted write becomes possible because the main agent can now change things only a specialist could. Every task lists the writes it expects, the grader fails any other write, and `compare.py` also lists tasks whose writes changed. A lost thread concerns a conversation a specialist carried over several turns. It is caught by a multi-turn task in each domain that takes more than one turn, graded at the end.